**After the customer links: the developer's step on every call**

Linking a customer's Claude organization to an app was the first step, and picking the payer came next. In the beta launched on November 17, 2026, that choice was made separately for each call, whether the app used `/v1/messages` or `/v1/chat/completions`. The developer expressed it with `billing_policy`. The setting belonged to Linked billing, whose beta header is `user-profiles-billing-2026-10-01` and which served customers whose organization paid Anthropic directly for API usage.